Someone inheriting the scripts for a sports-news digest finds two URL overrides in the shell profile, left from an old experiment. She isn't sure which of them still affects the `ant` command-line tool (1.43.0 or later).

The scripts use Claude Models on Google Cloud (Anthropic managed), the Claude API that Anthropic operates through a Google Cloud project. There, `ant` doesn't use `--base-url` or `ANTHROPIC_BASE_URL`, so that leftover does not change the URL.

The other one does. `--google-cloud-base-url` or `ANTHROPIC_GOOGLE_CLOUD_BASE_URL` overrides the URL, and the address that it names receives the Google access token. A stale value therefore sends both the requests and the token to the old address. She removes it:

```bash
unset ANTHROPIC_GOOGLE_CLOUD_BASE_URL
```

With no base URL, the workspace ID in `ANTHROPIC_GOOGLE_CLOUD_WORKSPACE_ID` is needed.